One table in a financial analyst's report shows percentages with two decimals, another shows none, and the dates come in three styles. He wants a sample of number rules to hand to Claude.

The data presentation rules in the applying-brand-guidelines example skill cover this. The skill is a package of brand instructions in the claude-cookbooks repository, and its number rules read:

```markdown
**Numbers**:
- Use comma separators for thousands
- Currency: $X,XXX.XX format
- Percentages: XX.X% (one decimal)
- Dates: Month DD, YYYY
```

Under these rules, thousands take commas, currency carries a dollar sign and two decimals, every percentage has exactly one decimal place, and dates lead with the month. Tables get alignment rules as well: the skill tells Claude to right-align numbers and left-align text. Table headers are in brand blue, and rows alternate in color.